**Coming back to self-hosted Claude Managed Agents on Compose after a break. Do I regenerate `.env` each time? I've also forgotten how I made it.**

Keep it. If a `.env` file from an earlier run exists, skip the creation command altogether. Docker Compose reads the stack's secrets from that file, which sits beside `docker-compose.yml`. Only when there is no `.env` do you create one:

```bash
(umask 077; set -C; cat > .env) <<EOF
CMA_PG_USER=cma_server
CMA_PG_PASSWORD=$(openssl rand -hex 32)
ANTHROPIC_API_KEY=sk-ant-...
CMA_SERVER__API_KEY=$(openssl rand -hex 32)
CMA_STORE__CREDENTIALS_ENCRYPTION_KEY=$(openssl rand -base64 32)
EOF
```

`openssl` generates the database password, the server API key and the encryption key. One value is left to you: open `.env` in an editor and replace `sk-ant-...` with your real Claude API key. Note that the encryption key uses `-base64` while the other two use `-hex`.